`compare.py` and `estimate.py` are scripts of the `single-agent-loop` skill in Anthropic's single-agent-loop-kit repository.

```text
scripts/compare.py <flow dir> <before> <after>
scripts/estimate.py <flow dir> <measured variant> --reps N
```

`compare.py` puts two eval runs side by side on task completion, latency, model calls, tokens and cost, lists the tasks whose writes or routes changed, and says whether the change holds. `estimate.py` estimates the next run's tokens from one already measured, and with `--actual <variant>` shows the estimate next to what a finished run used. The flow dir has one subfolder per variant and is `.claude/hillclimb/<name>/` unless the team keeps results somewhere else.